A technical writer who used Claude Code to tidy sample code could never recall the exact spelling of its commands. She kept a sticky note on her monitor listing the ones that start with a slash, and she checked it before typing each one.

Fuzzy matching made the note less necessary. The term means that typed text is matched to commands approximately, without needing to be exact. Claude Code added it for slash commands, the commands entered at the prompt with a leading `/`, and two releases reported it. Version 0.2.21 listed fuzzy matching for `/commands`, and version 0.2.26 listed fuzzy matching for slash commands. Both were dated April 2, 2025. With it, she could type a slash and her best recollection of a name, and `claude --version` told her which version she had installed.